Step 6, "Match behavior," of the Claude Code Migration Kit uses one of two judges. If the old tests hit the public surface (CLI, API, exported interface), they are the judge: they run against the new code, and every failure is triaged as regression, inherited or environment by also running it against the old code. If the tests import source-language internals, the judge is the portable parity harness built with `prompts/00b-judge-setup.md`, which is run against both old and new code with the results diffed.